Questions about return on ad spend (ROAS), customer acquisition cost (CAC), top-performing SKUs (individual product items) and profit margins are among those that a commerce brand can put to Claude through one marketplace plugin. Its listing claims that the replies rest on consistent, reconciled data and not on raw API pulls, and it sums up the offer as "Turn Claude into your data analyst." That plugin is Polar Analytics, from Polar.